A ticketing startup for live concerts has uninstalled its breached connection software from Kubernetes, and the engineer now holds a list of leftover Secrets to destroy. He wants a command to run and a way to confirm that the namespace is clean.

For a compromised MCP tunnel in Claude Enterprise installed with Helm, the starting point is:

```bash
kubectl -n mcp-tunnel delete secret mcp-tunnel tunnel-connect
kubectl -n mcp-tunnel get pods,secrets
```

The first line names only two Secrets, so edit it before running. It must name every Secret found for a token, a certificate authority (CA) or a certificate, such as `tunnel-setup`, `tunnel-ca` or `tunnel-tls` where they exist. The second line is the check: its output should show nothing from this install, apart from any renewal pods that stay on Argo CD. An install with another name uses that name in place of `mcp-tunnel`.